A cost accountant has a new overhead figure and types it in during the rates questions of setup. She doesn't know that IT configured that same rate on the machine months ago.

In the Claude for Manufacturing plugin, step 10 of the `onboarding` skill normally puts a typed rate into an approval draft and saves it after a yes. That changes when the rate is already set as an environment variable, here `MFG_BURDEN_RATE`. Her number is then not stored, not put in the draft and not repeated. The skill says by name that the variable is set and wins, and that the variable is where the rate changes.

This follows from how the plugin resolves rates: the environment is the stricter of its two routes and is used first whenever it is set. To apply her new figure, someone has to change `MFG_BURDEN_RATE` itself.